Account team confirmation is an extra check in step 2 of setting up to offer Enterprise Frontier Safeguards (EFS) to customers on Claude Platform. It applies to an organization that has EFS only for the company's own use, and equally to one that once had it that way. The Anthropic account team should confirm that the company can offer EFS to its customers. A company with no account team reaches the Anthropic sales team at claude.com/contact-sales.